**Incident review: one failed upload, one slow failure (Anthropic Ruby SDK)**

*Summary.* A Ruby import worker uses the Anthropic Ruby SDK to upload a large file to the Claude API and then send a non-streaming message. During a period of network trouble, the two steps failed in opposite ways.

*Upload step.* The upload gave up after a single attempt. The worker had passed a raw `IO` descriptor to `anthropic.files.upload` to keep memory use low. That input is valid, but the SDK turns retries off for it: the descriptor might be a pipe, a pipe can't be rewound, and the library has no way to tell a pipe from a file.

*Message step.* The message request stalled and took far longer than expected to report an error. No time limit had been configured, so the 10-minute default for non-streaming requests applied. Timed-out requests are retried by default, which is why `Anthropic::Errors::APITimeoutError` reached the logs late.

*Change made.* The file exists on disk, so the worker now passes a `Pathname`. This avoids paging the large file into memory, and it sends the file name too.

```ruby
require "pathname"

anthropic = Anthropic::Client.new
file_metadata = anthropic.files.upload(file: Pathname("/path/to/file"))
puts(file_metadata.id)
```

The uploaded file's ID is read from `file_metadata.id`.

*Alternatives considered.* The `file:` parameter also accepts contents directly, through `File.read("/path/to/file")` or a `StringIO`. An `Anthropic::FilePart` adds control over the file name, the content type, or both:

```ruby
file = Anthropic::FilePart.new(File.read("/path/to/file"), filename: "/path/to/file", content_type: "...")
anthropic.files.upload(file: file)
```

The team kept `Pathname` because this file is large and its existing name is the right one.